A Windows prompt that reads `PS C:\` belongs to PowerShell, and one that reads `C:\` with no `PS` belongs to CMD. This difference decides which command installs Claude Code. When there is no `PS`, the CMD line applies:

```batch
curl -fsSL https://claude.ai/install.cmd -o install.cmd && install.cmd && del install.cmd
```

When the prompt starts with `PS`, the PowerShell line applies:

```powershell
irm https://claude.ai/install.ps1 | iex
```

Both lines are Windows forms of the Claude Code native install, the recommended install method.